**Briefing: the Knowledge Catalog plugin for Claude**

Knowledge Catalog is a plugin listed in the Claude plugin marketplace on claude.com. Its page is at https://claude.com/marketplace/plugins/knowledge-catalog.

The listing describes the plugin in a single sentence: "Connect to Knowledge Catalog to discover, manage, monitor, and govern data and AI artifacts across your data platform". That sentence has four parts.

- **The connection.** The plugin connects to Knowledge Catalog, so the plugin and the thing it connects to share one name.
- **The activities.** The listing names four of them, in this order: discover, manage, monitor, and govern.
- **The objects.** Those activities apply to data and AI artifacts, which means the stated coverage is not limited to data alone.
- **The scope.** The work extends across the user's data platform.

These capabilities are the listing's own claims about the plugin.

Besides the description, the marketplace page has a "Plugin source" entry with a link labelled "View source". It also displays an install count, which read 619 when the page was recorded.